A diff of captured requests shows what changed on the wire, but a developer also wants to know where in the codebase an edit comes from. On Claude models with preserved thinking, such as Claude Opus 5.5, rewriting anything already sent invalidates the `thinking` blocks after the edit. Searching the repository for the patterns that typically cause such rewrites complements the request diff, and the same credential-free Python 3 script handles it: `prefix_diff.py --scan`.